**Tightening an agent's rules after the session has already started**

*Our support agent on Claude Managed Agents is twenty minutes into a session when our backend finds out the customer's plan doesn't cover refunds. Do I have to kill the session and start over with a new prompt?*

No restart is needed. Claude Managed Agents (in beta) accepts a `system.message` event, which gives a session privileged system-level context partway through. Revised constraints like your refund rule are one of its intended uses, along with a change of persona or context that your application fetches at runtime.

One condition applies: the agent's primary model has to support `system.message`. If it doesn't support mid-conversation system injection, the API rejects the event with a `model_does_not_support_mid_conversation_system` validation error, so check your model's support before you build on it.